When adapting an existing Go stream loop to automatic custom tool execution in Claude Managed Agents, remove only the part that runs the tool. Everything else stays in your code: sending the `user.message`, printing what the agent writes, and answering calls paused with an `ask` permission by allowing or denying them. The removed part now belongs to the session tool runner, the Go SDK helper built by `client.Beta.Sessions.Events.NewToolRunner`, which runs the allowed calls and sends their results.